A game studio localizes dialogue by sending Claude a long style guide and character glossary, followed by one new line to translate. No line is ever sent twice. The developer enabled request-wide caching because it was the shortest change.

For this prompt shape it is the wrong tool. Automatic caching on the Claude API (the top-level `cache_control` field) places its breakpoint on the last cacheable block, which here comes after the unique line. Every request then pays the cache write premium on bytes that are never read back. The same applies to any prompt ending in retrieved rows, per-request context or a one-off question.

An explicit marker at the end of the shared portion fixes it:

```json
"system": [
  {"type": "text", "text": "<style guide and glossary>", "cache_control": {"type": "ephemeral"}}
],
"messages": [
  {"role": "user", "content": "<line to translate>"}
]
```

The line to translate now falls after the breakpoint.